A business should receive one figure for a metric regardless of which analyst handles the request, and that depends on everyone querying against identical definitions. A team using Claude Cowork gets there by sharing a single skill that holds its warehouse model, certified metrics and answer format. That skill is the Data plugin's `/write-query`, customized for the team and then passed along to teammates.